**Q: Go and C# both hide the `tool_result` wrapper from me, so they're equally stuck when it comes to caching tool output, right?**

Half right. In the Claude SDK tool runner (beta), neither language lets you alter the outer `tool_result` block. The outcomes still differ.

C# assembles that block internally and offers no hook, so adding `cache_control` before it is appended is not currently supported.

Go has a way around it: the handler returns the inner content blocks, and those accept `cache_control`:

```go
return anthropic.BetaToolResultBlockParamContentUnion{
	OfText: &anthropic.BetaTextBlockParam{
		Text:         fmt.Sprintf("Found 3 documents matching: %s", input.Query),
		CacheControl: anthropic.NewBetaCacheControlEphemeralParam(),
	},
}, nil
```

Here the ephemeral cache marker sits on the text block inside the result, which is the level the Go runner gives you control over.